**Q: New to this plugin. What are the exact tool names in Commerce Layer Metrics for shopping carts and for returned items?**

The Commerce Layer Metrics MCP server, a Claude marketplace plugin whose tools interact with the Commerce Layer Metrics API, has four general tools for each of those resources.

For carts, the names are `carts-breakdown`, `carts-date-breakdown`, `carts-search` and `carts-stats`.

Returns get the matching set: `returns-breakdown`, `returns-date-breakdown`, `returns-search` and `returns-stats`.

All eight are lowercase and hyphenated, and the resource name is plural (`carts`, `returns`). In each set the suffixes are the same four: breakdown, date-breakdown, search and stats. Orders, the third resource that the server covers, have tools with those suffixes too.